**Questions and Answers About J.Crew's Style Advisor**

*What is Style Advisor?*
It is an AI stylist on JCrew.com, launched on November 12, 2026, that recommends complete outfits.

*Where do its outfits come from?*
They originate with J.Crew's stylists. Every recommendation starts from a look that those stylists created for the brand's catalog shoots, and Style Advisor displays it in photos so the whole outfit is visible. According to Anthropic's article on the launch, this is why the recommendations remain consistent with J.Crew's styling point of view.

*What styling principles does it follow?*
It follows the ones a J.Crew stylist would use in a store. J.Crew's stylists have been putting together complete looks for more than 40 years, balancing proportion, color and layering and combining pieces in unexpected ways.

*Does a single AI model do all the work?*
No. J.Crew's team built Style Advisor with Claude Code and used multiple Claude models, ranging from Fable to Haiku. Each model was matched to the work it does best.

*Does it draw on a customer's purchase history?*
At the November 12, 2026 launch, that was a plan for the future. J.Crew said it would, over time, make Style Advisor more personal by tailoring suggestions to each customer's preferences and past purchases.

*Did J.Crew plan to expand it?*
At launch, J.Crew planned to bring Style Advisor to more markets and more product lines over time.